**Postmortem: one shared environment file, two authentication mistakes**

**Context.** A team building Linked billing (Claude API, beta), which bills requests to customers' Claude organizations, loaded one environment file on every machine. Its Python SDK worker was meant to authenticate as the operator service account, the developer identity that sends billed requests, through federation.

**The file (excerpt).**

```bash
export ANTHROPIC_AUTH_TOKEN="..."   # added for cURL experiments
export ANTHROPIC_IDENTITY_TOKEN_FILE=/run/tokens/shared.jwt
export CLIENT_ASSERTION_FILE=/run/tokens/shared.jwt
```

**Finding 1: federation was bypassed.** SDK and CLI calls take the service account's federation settings from environment variables, with the federation JWT's file in `ANTHROPIC_IDENTITY_TOKEN_FILE`. Both `ANTHROPIC_AUTH_TOKEN` and `ANTHROPIC_API_KEY` outrank federation, so the worker used the token. That variable holds the service account's access token for cURL requests to the Claude API and belongs only where those requests run.

**Finding 2: one JWT served two purposes.** Requests to `auth.claude.com` authenticate with a client assertion, a JWT that the team's identity provider issues for the app's **Expected audience**. The assertion and the federation JWT usually need different audiences, so they go in separate files.

**Corrected worker environment (excerpt).**

```bash
unset ANTHROPIC_AUTH_TOKEN ANTHROPIC_API_KEY
export ANTHROPIC_IDENTITY_TOKEN_FILE=/run/tokens/federation.jwt
export CLIENT_ASSERTION_FILE=/run/tokens/assertion.jwt
```

**Follow-up.** The review also found code that loaded the assertion once at startup. The JWT in that file rotates, so the code now opens the file again for every request to `auth.claude.com`. The cURL token moved to a separate shell profile that SDK and CLI jobs never load.